Getting the Claude app onto your phone can start from inside a Claude Code session. The address claude.ai/mobile sends each phone to the app store that matches it, and Claude Code can show that address as a QR code. Any one of three equivalent commands brings the code up: `/mobile`, `/ios`, or `/android`. Because all three behave identically, the one you type doesn't need to match the phone you own.